A property-management startup uses Claude through the Claude API to summarize sublease agreements. The developer has been tweaking the prompt, skimming two or three outputs and deciding by feel whether things improved.

A prompt often needs testing and optimization before it is production ready. The way to judge readiness is a systematic evaluation of summary quality that combines quantitative and qualitative methods. The developer should build an empirical evaluation on the success criteria defined for the product, then use it to optimize the prompt.

Five metrics are worth considering:

- **ROUGE scores:** overlap with an expert-written reference summary.
- **BLEU scores:** precision of n-gram (word sequence) matches with references.
- **Contextual embedding similarity:** closeness in meaning to the reference.
- **LLM-based grading:** a model such as Claude scores summaries against a rubric.
- **Human evaluation:** legal experts judge the summaries themselves.